After installing its own servers for all staff, a furniture manufacturer wants Claude's Slack sessions to run on them, and its developer has been asking an administrator to switch each channel by hand.

That handwork is mostly unnecessary. The Claude Tag API (beta, Claude Enterprise organizations only, header `experimental-claude-tag-2026-10-21`) allows a channel or workspace to be put on a self-hosted runner pool that every member may use. The developer sends the pool's ID through Update Slack Channel or Update Slack Workspace, with the placeholder below replaced by the real value:

```json
{"settings": {"environment_id": "ccpool_..."}}
```

A pool that the organization doesn't have returns `404`. One exception remains: if the channel or workspace currently sits on a restricted pool, which only some members may use, changing its environment returns `400` with `runner_pool_restricted`. An organization owner moves those levels in claude.ai.